**Meeting recap, shopping assistant, fraud check: three non-promptable offerings**

A meeting recap, a shopping assistant and a fraud check are typical non-promptable offerings on Claude Platform, meaning each reliably limits the instructions to Claude, the output from Claude, or both.

- **Meeting recap:** limits the instructions. Only the builder writes them, and people get a summary.
- **Shopping assistant:** limits the output. People ask in their own words and get only the builder's listings.
- **Fraud check:** limits both. People make a purchase and see "approved" or "declined."

Each limit counts toward the classification only if the product enforces it.